**Q: What is Claude Code loading before I type anything, and can I trim it?**

A new session's context, the material sent to the model with each request, already contains the tool definitions, the system prompt, CLAUDE.md and whatever else gets loaded at startup. Run `/context` in a fresh session to see it. Lydia Hallie's August 14, 2026 article on Claude Code sessions suggests a few ways to slim it down. Keep CLAUDE.md to specific instructions, and move workflow-specific ones into skills, which only get loaded when they are used. If there is an MCP server you don't need in the current session, turn it off with `/mcp`.